When Anthropic loses access to a customer-owned Amazon S3 bucket in the Enterprise Frontier Safeguards (EFS) beta, the goal is to bring the IAM roles back in precisely their earlier form. The method depends on the tool that built them. For one tool, the right move is to reach your Anthropic account team immediately and avoid three actions: updating the stack, deleting it, or adding another stack for that bucket. That rule applies to buckets set up with CloudFormation.